**Q: I know `--runs`, `--model` and `--threshold` for plugin evals. Are there other flags, and where do I see everything my version supports?**

There are more. Beyond the options that most runs use, Claude Code's `claude plugin eval` command, which runs a plugin's eval cases and reports scored results, also accepts `--case`, `--tag`, `--output-dir`, `--report`, `--allow-real-servers`, `--keep-temp`, and `--verbose`.

To see the complete set, ask the command itself from your shell:

```bash
claude plugin eval --help
```

The command requires Claude Code v2.1.269 or later. One caution applies if you use `--tag`: put the eval target before it, because a target written after `--tag` can be read as a tag.